**Reselecting a Draining bucket whose IAM roles are gone**

A **Draining** bucket, one that a workspace used earlier but none uses now, shouldn't be selected for a workspace again while its IAM roles are missing. The rule covers customer-owned Amazon S3 buckets in Enterprise Frontier Safeguards (EFS, in beta). On Claude Platform on AWS, or if your roles have fixed names, Anthropic doesn't check a **Draining** bucket before the save. The save can therefore succeed even though Anthropic can't write to the bucket.